When an image has already been uploaded, or can be fetched from a web address, a Terraform-managed deployment can point to it from an initial user message instead of embedding its data. For an earlier upload, the Anthropic Terraform provider's `anthropic_beta_deployment` resource expects the file's ID in `file_id`, inside `source.file`. For a remote image, it expects the address in `url`, inside `source.url`, so that name appears at two levels.

```terraform
image = {
  source = {
    url = { url = "https://example.com/diagram.png" }
  }
}
```